**`always_awake` or `automatic` when nothing is stored**

`always_awake` can be the starting mode of a Claude Tag channel that stores no reply mode. This happens when a person attached the channel to an on-call setup before Claude's first use, and that person can pick another mode. `automatic` is what Claude uses when there was no such attachment and nobody chose an unstored mode in Slack. The setting is `reply_mode` in the Claude Tag API, which is in beta for Claude Enterprise organizations.